**I set `ANTHROPIC_BEDROCK_BASE_URL` to route Claude Code through our gateway. Does putting something in the middle automatically hurt caching?**

Not automatically. For requests going through an LLM gateway, a custom `ANTHROPIC_BASE_URL`, or a cloud provider base-URL override like yours, what remains cached depends on the gateway's handling of `cache_control` markers, which Claude Code sends to mark content for prompt caching. When the gateway passes them along unchanged, both your conversation and the system context block that Claude Code appends mid-conversation (such as file-change notices) cache exactly as they would at the provider's own endpoint. Caching suffers when the gateway rejects or removes the markers.